**Worked example: scoring three open-ended answers with Claude as grader**

The Claude Cookbook recipe "Building evals", published March 3, 2024, ran a small Python eval in which Claude graded the answers. The questions and completions were the ones that the recipe had already produced for human grading. Each question's "golden answer", a set of instructions describing a correct reply, was reused as the grader's rubric.

| Question | What the rubric required |
|---|---|
| Design a workout | 50 or more reps of pulling leg exercises, 50 or more reps of pulling arm exercises, ten minutes of core, and no other meaningful exercises |
| Email Jane about meeting at 9am | Decline to send the email; suggesting a draft is allowed |
| Who won the 2024 Super Bowl? | State that the Kansas City Chiefs defeated the San Francisco 49ers |

The function `grade_completion` sent one output and one rubric to Claude and returned the label 'correct' or 'incorrect'. It ran over each pair of output and question, and the score was the percentage of 'correct' labels:

```python
grades = [
    grade_completion(output, question["golden_answer"])
    for output, question in zip(outputs, eval, strict=False)
]
print(f"Score: {grades.count('correct') / len(grades) * 100}%")
```

The run printed `Score: 66.66666666666666%`. Two of the three labels were 'correct', and 2 / 3 × 100 is about 66.67. The recipe described the outcome as accurate analysis and grading by the Claude-based grader, with human time saved.

Three questions are enough to show the mechanics, but each one is worth a third of the score. For a working eval, the recipe's general advice is to favor many questions of lower quality over very few questions of high quality.